Anthropic's Files API removes the need to resend the same content with each Claude API request. A file goes to Anthropic's secure storage a single time and receives a unique `file_id`, and any number of later requests refer to it by that ID. Reuse depends on retention: a file is kept until it is explicitly deleted or reaches its configured expiration. For that reason the Files API is not eligible for zero data retention (ZDR).